# Worked Example: Returning a Weather Result to Claude with cURL

A shell script has asked `claude-opus-5-6` "What is the weather in Paris?" through the Claude Messages API, offering a tool called `get_weather`. The reply contained two content blocks: a `text` block reading "Let me check the weather." and a `tool_use` block, which is how a tool call is expressed. That block carried the `id` `toolu_abc123`, the `name` `get_weather` and the `input` `{"location": "Paris"}`. The script looked up the weather and got "72°F and sunny". It now sends a second request:

```bash
curl https://api.anthropic.com/v1/messages \
  -H "Content-Type: application/json" \
  -H "x-api-key: $ANTHROPIC_API_KEY" \
  -H "anthropic-version: 2026-10-21" \
  -d '{
    "model": "claude-opus-5-6",
    "max_tokens": 16000,
    "tools": [{
      "name": "get_weather",
      "description": "Get current weather for a location",
      "input_schema": {
        "type": "object",
        "properties": {
          "location": {"type": "string", "description": "City name"}
        },
        "required": ["location"]
      }
    }],
    "messages": [
      {"role": "user", "content": "What is the weather in Paris?"},
      {"role": "assistant", "content": [
        {"type": "text", "text": "Let me check the weather."},
        {"type": "tool_use", "id": "toolu_abc123", "name": "get_weather", "input": {"location": "Paris"}}
      ]},
      {"role": "user", "content": [
        {"type": "tool_result", "tool_use_id": "toolu_abc123", "content": "72°F and sunny"}
      ]}
    ]
  }'
```

Three messages tell the conversation in the order it happened. First comes the original question. Second is the assistant turn, with both its `text` block and its `tool_use` block. Third is a `user` message whose content array holds a `tool_result` block, the carrier for tool output. The weather string goes in that block's `content`, and `tool_use_id` repeats `toolu_abc123` to tie the answer to the call.

The `tools` array is sent again, identical to the one in the first request, and the endpoint and the three headers stay the same too.